A meeting-notes tool chats freely about a transcript, then sets `output_format` only on the turn where it extracts action items. On that turn the developer expected a label ending in `_changed`, but the Claude API's comparison of the two requests says `unavailable`.

This is how cache diagnostics treats certain parameters. When `model`, `system` and `tools` match the request named in `diagnostics.previous_message_id` but another prompt-affecting parameter differs, `cache_miss_reason.type` is `unavailable`. Those parameters are `tool_choice`, `thinking`, `context_management`, `output_config`, `output_format` and the set of active `anthropic-beta` headers. The result does not say which one changed, and the request itself is processed normally.

Keep all of these constant for the lifetime of a cached conversation. The developer should compare them across the two calls and settle on one set of values from the first turn. Very long conversations can also yield `unavailable`.